Esc, in the Code tab of the Claude Desktop app, stops Claude's response. Tab or Right arrow accepts the suggested prompt when the prompt box is empty. Ctrl+O cycles view modes, which control how much detail the chat transcript shows; the modes are Normal, Thinking, and Verbose. None of these shortcuts uses the Cmd key, so no conversion is needed on Windows or Linux.